An install of a Claude Enterprise MCP tunnel can approach expiry with no alert in claude.ai. This happens when a different install holds a longer-lived connect token or certificate authority (CA), or when the item expiring is the server certificate. The cause is the scope of the tunnel page's warning, which looks only at the last valid token or CA and fires 30 days ahead, also too late for **Your own CA** users.